# Why openshell-policy reads audit evidence from log text

The openshell-policy reference in anthropics/claude-quickstarts keeps a record of what happens to agents' NVIDIA OpenShell sandboxes. OpenShell's supervisor emits OCSF events, which include its verdicts on network connections, and OpenShell's docs describe exporting them as JSONL to `/var/log/openshell-ocsf.YYYY-MM-DD.log` inside the sandbox. The project reports that on OpenShell 0.1.2 with the docker compute driver it could not get structured events by either of two routes.

The first route was the file. The project turned export on globally:

```
openshell settings set --global --key ocsf_json_enabled --value true
```

After it created a sandbox and made a network request, the supervisor logged `OCSF JSONL logging toggled`, yet neither container held a `/var/log/openshell-ocsf.*.log` file and nothing logged an error. The supervisor container ran as `65534:65534` on a read-only root filesystem, with an empty `/var/log` owned by root. The project had expected the documented file on a writable path, or a startup error saying export is unavailable.

The second route was the gateway's log stream. `WatchSandbox` and `GetSandboxLogs` returned OCSF events as `SandboxLogLine`s with `level: "OCSF"` and a shorthand string in `message`:

```
NET:OPEN [INFO] ALLOWED /usr/bin/curl(0) -> example.com:443 [policy:r engine:opa]
```

The `fields` map, documented as "structured key-value fields from the tracing event", was empty on every line.

With no file available, `agentpolicy collect-audit` takes its evidence from the log stream. That has a cost: the shorthand mixes the supervisor's verdict with text the sandboxed program chooses, namely the binary path, host and request path. Anything that turns such lines into evidence must defend against injected text, and the parser in `src/agentpolicy/shorthand.py` does so. Structured fields, ideally the full OCSF JSON, would make that defence unnecessary.